After a busy product launch, the "last synced" badge in a cosmetics brand's admin tool turned green, yet the newest Claude organization events were missing from the list. The sync makes one request per run and marks itself finished.

A Compliance API Activity Feed request with `before_id` returns the page adjacent to the cursor, which is not necessarily the most recent page. Reading proceeds forward toward the present, one page at a time. When a response has `has_more: true`, the client has not caught up. The unfetched pages are the newer ones, lying between that response's `first_id` and the present, and they stay unread until the loop finishes or runs again.

The sync should keep requesting, passing each `first_id` as the next `before_id`, until `has_more` is `false`. Only then should it persist the cursor and turn the badge green.